Daniel, a freelance developer, is quoting a job for a podcast producer who wants a bot to join Zoom calls hosted by outside guests and record them. He needs to list every key and token to gather before coding starts.

For a bot built on the Zoom Meeting SDK for Linux, the meeting-sdk/linux skill in the partner-built Zoom plugin (anthropics/knowledge-work-plugins on GitHub) names four credentials:

1. A Zoom Meeting SDK App's Client ID and Secret, created at the Zoom Marketplace (marketplace.zoom.us).
2. A JWT token, generated from that Client ID and Secret.
3. For external meetings, an OBF token or a ZAK token, obtained via the REST API.
4. For raw recording, an optional Meeting Recording Token, obtained via the API operation `meetingLocalRecordingJoinToken`.

Because the guests' calls are external meetings, Daniel needs the first two items plus either an OBF or a ZAK token. The recording token is optional.